**`Anthropic` package versions 3.X and below**

Versions 3.X and below of the NuGet package `Anthropic` were not the official Anthropic SDK for C#. Those releases carried the tryAGI SDK, a client built by the community. The tryAGI project has since moved to its own NuGet package, `tryAGI.Anthropic`, and the name `Anthropic` refers to the official SDK from version 10 onward.